iGent AI, based in London, builds Maestro, a software engineering agent described as an AI partner that transforms conversations into executable code. Its CEO and Co-founder, Sean Ward, was quoted in Anthropic's August 12, 2025 announcement saying that Claude Sonnet 4 with 1M token context had "supercharged autonomous capabilities in Maestro." He said the change unlocked production-scale engineering, with multi-day sessions on real-world codebases.